At a language-tutoring startup, two things edit the same Claude Managed Agents agent: an admin panel used by several curriculum writers, and a deploy script that pushes the canonical configuration. Writers should not overwrite each other unknowingly, while the script should always win.

The `version` field on agent updates handles both cases, because it has been optional since July 22, 2026. The admin panel should send `version`, which turns on optimistic concurrency: the update is checked against the version supplied, and a mismatch produces a 409 error. The panel can treat that 409 as a cue to show the writer a conflict. The deploy script should leave `version` out, in which case Claude Managed Agents applies the update unconditionally. That path skips the mismatch check, so it suits only callers meant to override other edits.